**Claude Haiku 5.5 lists two cutoff dates. Are they different, and which matters for questions about recent events?**

For Claude Haiku 5.5 they are the same month: the training data cutoff is June 2026, and so is the reliable knowledge cutoff. The second is the one that speaks to your concern, since it marks the date through which the model's knowledge is most extensive and reliable.

Across the lineup, Claude Fable 5.2 also has a reliable knowledge cutoff of June 2026. Claude Sonnet 5.6 and Claude Opus 5.6 go four months further, to October 2026. A question about something from August 2026 falls after the cutoff of Claude Haiku 5.5 and Claude Fable 5.2 but before that of the other two.